**Does "Block other accounts after a member signs in" also stop people from plugging their own model provider into Claude Desktop?**

No. With that Enterprise Admin Console switch on, people can still set up an inference provider inside the app, and they can still use the Claude API account sign-in. For devices that use standard Claude Desktop, you shut off both routes by setting `deploymentMode` to `1p` in a managed profile. Add `forceLoginOrgUUID`, set to your organization's ID, to the same profile, because the block doesn't apply on those devices and sign-in would otherwise lose that limit. Be aware that with `deploymentMode` set to `1p`, the app ignores the admin console.